Older Claude API code written for Claude Sonnet 3.5 in the summer of 2024 may carry an extra beta header whose job was to allow outputs of 8,192 tokens. Anthropic moved that output length out of beta on August 19, 2024, so the header was no longer required from then on. The header in question is this one:

```
anthropic-beta: max-tokens-3-5-sonnet-2024-07-15
```